If a Claude batch is created on day 0 and uses the full 24-hour maximum to finish, about 28 days remain for collecting its output, because the 29-day availability window is counted from creation. A full day of processing is the upper limit rather than the norm, since most batches are done within 1 hour. These timings apply to the Message Batches API, Claude Platform's asynchronous way of running Messages API requests.